A travel planning app greys out its chat box whenever the agent has outstanding tool requests, and it queues anything the traveler types. It also assumes that the agent stays frozen until every fare search has been answered. Travelers complain about the locked input.

With async tools in Claude Managed Agents (beta, header `managed-agents-2026-04-01`), the agent can work and respond while tool calls are open, so both assumptions can go. The session reports `requires_action` on an idle event when calls are waiting on the client and nothing else runs. That state doesn't mean that nothing will run until every call has an answer. The thread can go `running` after only some of the answers, or with no input from the client at all.

The app can unlock the chat box and send the traveler's message at `requires_action` without delay. Its status display should also accept a return to `running` while searches remain open.